Quiz scores, quiz attempts, and time spent in Claude Academy remain hidden from an employer even when a course counts toward the company's Claude organization. What is visible for such a course is the course, a status, an email address or Claude account ID, and three dates: enrolled, finished, and badge earned. The people with that view are the organization's owners, its admins, and any members whose role includes the Analytics permission.